**Changing where Claude spans end up**

The destination of spans for Claude requests is determined by whatever component sends them out of the application, and with Anthropic SDK tracing that component is the application's OpenTelemetry exporter. A console exporter prints the spans; an OTLP exporter pointed at an observability platform delivers them there. The Anthropic SDK sits earlier in the chain. It creates the spans inside the application and leaves transmission to the exporter.